While Claude was gathering shipping quotes for Elena, a purchasing assistant, a carrier's site asked her to prove she was human by picking out images. She solved it herself and later asked her admin whether Claude could ever take a shot at these.

It can, if the organization allows it. The **CAPTCHAs and other human checks** setting gives users a **Let Claude try** option when a site presents a CAPTCHA, for example in Claude Desktop's built-in browser or in the Claude in Chrome extension. Team and Enterprise plans both have the setting off by default, which is why Elena saw no such choice. Organizations that have enabled HIPAA can't get it at all. With the setting off, users aren't stuck: they can finish the check themselves, as Elena did.